A design agency and its sister studio share one fleet of Macs, and Priyanka pushes settings to them through Jamf Pro. Each business has its own Claude organization. She wants Claude Desktop to admit accounts from either one and refuse all others.

The policy key for this is `forceLoginOrgUUID`, which administrators on Team or Enterprise plans can deploy. On macOS it belongs in the configuration profile for the `com.anthropic.claudefordesktop` domain, where Claude Desktop reads its preferences. For more than one organization, Priyanka sets the key as a string that contains the JSON text of the array:

```
<key>forceLoginOrgUUID</key>
<string>["<uuid-1>","<uuid-2>"]</string>
```

She replaces the placeholders with the two organization UUIDs. The app picks up the value at launch, so each user quits and reopens Claude Desktop once the profile arrives.